A research analyst is drafting a one-page reference sheet for new teammates about an add-on they use with Claude. She has already copied the tool names that begin with the same short prefix, but her count is seven short of the total, and she wants the rest spelled correctly.

The add-on is the Intapp Celeste connector, listed on the Claude Marketplace, which gives Claude access to Intapp Celeste products. It has 17 tools. Ten start with `dc_`, such as `dc_find_records` and `dc_query`. The seven she is missing carry no `dc_` prefix:

```
search_companies
get_company_by_intapp_id
search
get_contents
find_similar
answer
research
```

On her sheet, `search` and `search_companies` each get a line, because the listing names them as separate tools. With these seven added to the ten `dc_` tools, her list for the Intapp Celeste connector is complete.